**Q: I keep seeing "RAG" mentioned for apps built on the Claude API. What is it, in plain terms?**

RAG stands for Retrieval Augmented Generation. It is a technique for working with documents that are too big to fit into a single prompt. Your application cuts the document into smaller pieces, called chunks. When a question comes in, it picks the chunks most relevant to that question and puts only those into the prompt that it sends to Claude.

Picture an 800-page financial report. The report might be divided into chunks such as Strategy Outlook, Balance Sheet and Auditor's Report, and a question about the balance sheet would travel to Claude with that chunk alone. One caution applies: the chosen chunks might not hold all the context that Claude needs.